# Worked example: reading the Summary Indexing evaluation log in the Claude Cookbook RAG guide

This example reads the recorded Level 2 run from the Claude Cookbook's retrieval augmented generation (RAG) notebook, written in Python and published July 2, 2024. Level 2 is Summary Indexing, in which a chunk's heading, text and summary are embedded as one string with Voyage AI's `voyage-2` model. The evaluation set has 100 questions.

**Running averages.** After every 10 questions, the retrieval evaluation prints the current average precision, recall and Mean Reciprocal Rank (MRR). Three of those lines read:

```
Processed 10/100 items. Current Avg Precision: 0.5000, Avg Recall: 0.8000, Avg MRR: 0.8500
Processed 20/100 items. Current Avg Precision: 0.4000, Avg Recall: 0.6750, Avg MRR: 0.6667
Processed 100/100 items. Current Avg Precision: 0.4533, Avg Recall: 0.7142, Avg MRR: 0.7733
```

MRR fell from 0.85 to about 0.67 between the first two checkpoints, so neither early line predicted the final 0.7733.

**Comparison with basic RAG.**

| Metric | Basic RAG | Summary Indexing |
|---|---|---|
| Average precision | 0.43 | 0.4533 |
| Average recall | 0.66 | 0.7142 |
| Average MRR | 0.74 | 0.7733 |

All three retrieval metrics beat the baseline. The recorded run used Claude 3 Haiku for generation and Claude 3.5 Sonnet as judge, and a re-run on current models should be expected to give different absolute values.

**Elapsed time.** Retrieval scoring finished all 100 questions in about 6 seconds, near 16 items per second. The end-to-end stage, which generates and grades an answer, needed roughly 4.5 to 5.5 seconds per question, or an estimated 7 to 9 minutes overall.

**Final printout.** Once both stages finish, the notebook prints Average Precision, Average Recall, Average MRR, Average F1 and End-to-End Accuracy, each with the `:.4f` format for four decimal places.